Tomás has drafted a port-forwarding rule and reserved a public address so that Claude can call the seat-map tools at his theatre company. He would rather not open the server room to incoming traffic.

With an MCP tunnel in Claude Enterprise, he can discard that draft. The tunnel stack, the software that he deploys in his own network, needs DNS and outbound connections, and no inbound firewall rules. Its connections to Anthropic all use TCP port 443:

| Component | Destination |
| --- | --- |
| `tunnel-client`, the tunnel client | `elm.relay.anthropic.com` and `maple.relay.anthropic.com` |
| `setup`, the setup component | `api.anthropic.com` |

Tomás asks for those outbound rules and working DNS. The stack's proxy, `mcp-proxy`, must also reach his MCP servers as configured in his routes, and installing or upgrading needs `us-docker.pkg.dev` or a registry mirror on 443 TCP.